The prompt for an auto-parts counter assistant has four reusable layers, each already tagged: shop instructions, the parts catalog, the current promotions and the vehicle profile. Before adding one request-wide setting to cover the chat history as well, the developer checks whether there is room.

There is none. A Claude API request has 4 prompt cache breakpoint slots, and automatic caching, which is the top-level `cache_control` field, consumes one. Adding that field to a request that already carries 4 explicit `cache_control` markers returns a 400 error.

The assistant can keep three explicit markers and give the fourth slot to automatic caching. Since caching is a prefix match, a marker at the end of the catalog also covers the shop instructions ahead of it, so the marker on the instructions is a natural one to remove. The alternative is to keep all four markers and leave the top-level field out.